# What a session depends on in self-hosted Claude Managed Agents, and how each gap shows

A session relies on several parts beyond the model: a worker, repositories in its sandbox, and any MCP servers. Their failures look different from one another.

The worker is the process that polls the session's environment and runs tools such as `bash`. Its absence raises no error. Replies continue up to the first call requiring a worker, the session pauses there, and it proceeds when a worker executes the call. A failed mount of the session's memory stores also leaves a session stalled.

Repositories reach the sandbox by cloning. A clone that fails emits a `session.error` event, which names the cause to fix. If a repository is absent and no such event exists, teams that build their own sandbox image should check its startup order: `cma-with-repositories`, the script that clones the session's repositories, has to run ahead of the worker.

MCP servers fail without stopping the session, which simply goes on without the unreachable server's tools. Recovery has three stages:

1. Resolve the connection or authentication problem. For an MCP server on your internal network, your server must be allowed to reach a private address.
2. Send a message to the session, because each turn brings a retry of most failed connections.
3. Open a new session if the tools haven't returned, as some failures get no retry at all. Following a `401` error, that new session needs a vault with the MCP server's credential.